**I've rechecked my username and key and signed in again, but the server keeps rejecting my Claude Desktop SSH login. What should I give the person who runs it?**

Send the remote machine's administrator three things: your username, the output from running `ssh -v` against that machine, and the fingerprint of any key that you sign in with.

To print a key's fingerprint, run this in a terminal on your own computer:

```bash
ssh-keygen -l -f ~/.ssh/id_ed25519.pub
```

Replace `~/.ssh/id_ed25519.pub` with your own key file. For the `ssh -v` output, use the key, port and host values from the connection's settings in Claude Desktop, and on Windows run it in PowerShell.